**Q: CI steps for the claude-quickstarts Browser Use Demo tests?**

The test README of Anthropic's Browser Use Demo gives three steps for continuous integration: install the dependencies, run the tests with coverage, and generate a coverage badge.

```bash
# Install dependencies
pip install -e ".[test]"

# Run tests with coverage
pytest tests/ --cov=browser_tools_api_demo --cov-report=xml --cov-report=term

# Generate coverage badge
coverage-badge -o coverage.svg
```

The install step uses the `test` extras. The pytest command passes `--cov-report` twice, once with `xml` and once with `term`, whereas the README's other coverage example uses `--cov-report=html`. The last command writes the badge to `coverage.svg`.